**Design note: separating reads from writes in an admin tool on the Anthropic Python SDK**

Our internal tool wraps several beta resources under `client.beta.organization`. We want a confirmation prompt before any call that changes something, so each wrapped method is classed as a read or a write.

**Analytics needs no prompt.** Each resource under `client.beta.organization.analytics` exposes `list(**params)` and nothing else, and that method is a GET under /v1/organizations/analytics/. This holds for all fourteen: `summaries`, `users`, `apps.chat.projects`, `projects`, `connectors`, `plugins`, `skills`, `artifacts`, `usage`, `cost`, `usage_report`, `user_usage_report`, `cost_report` and `user_cost_report`.

**Settings must be classed by HTTP verb.** For the IP allowlist, the read and the write share the path /v1/organizations/ip_allowlist. `ip_allowlist.retrieve()` is the argument-free GET and `ip_allowlist.update(**params)` is the POST. Compliance settings work alike on /v1/organizations/compliance_settings, through `compliance_settings.retrieve()` and `compliance_settings.update(**params)`. The return type cannot tell us which call ran: both allowlist methods return `BetaIPAllowlist`, and both compliance methods return `BetaComplianceSettings`. The tool therefore shows the current value first and then prompts.

```python
def change_allowlist(client, confirm, **params):
    current = client.beta.organization.ip_allowlist.retrieve()
    if confirm(current):
        return client.beta.organization.ip_allowlist.update(**params)
    return current
```

Here `confirm` is our own prompt function.

**Both decisions on a spend limit increase request are writes.** Under `spend_limits.increase_requests`, the methods `approve(spend_limit_increase_request_id, **params)` and `deny(spend_limit_increase_request_id, **params)` each send a POST to /v1/organizations/spend_limit_increase_requests/{spend_limit_increase_request_id}, followed by /approve or /deny. Both get a prompt. They need separate result handlers, because approving returns `IncreaseRequestApproveResponse` whereas denying returns `BetaSpendLimitIncreaseRequest`.